Images that you built on one Claude Enterprise MCP tunnel release need another build when you verify a different release, and the new build uses the verified one. This applies to images made for a forward proxy, which a network that has one sets up ahead of the Docker Compose install. You skip that setup if this install already has it, or if you are following "add a host". An organization with an IP allowlist also has an Owner add an egress address, either the deployment's or the forward proxy's.